Three subsidiaries of a shipping-label company reach Claude in three ways: one through the Claude API, one through AWS and one through Google Cloud. The platform team wants each subsidiary's agent to execute tools on the company's own machines and asks whether one approach covers all three.

Self-hosted sandboxes for Claude Managed Agents are offered, in beta, on the Claude API, on Claude Platform on AWS, and on Claude Models on Google Cloud (Anthropic managed). The beta header is `managed-agents-2026-04-01`.

The Google Cloud subsidiary has extra work to plan: there you write your own worker, which calls the Environments Work endpoints. Authentication also varies. Through a cloud platform, the worker uses that platform's credentials instead of the environment service key, `ANTHROPIC_ENVIRONMENT_KEY`.